**What's INC-2044 in the oncall-kit repo? Did that outage really happen?**

No. INC-2044 is a fictional incident thread that serves as a test fixture in Anthropic's oncall-kit GitHub repository, at `test-fixtures/corpus/threads/INC-2044.md`. Its heading, dated 2026-05-20, carries the label "FICTIONAL — test fixture".

In the invented story, Mel Ortiz reports at 10:17 that code-host webhooks are delayed org-wide and that the provider's status page shows an incident on their side. At 12:05 Mel calls the incident over because merges are flowing again and the channel has been quiet. It relapses at 16:20, when Mel writes that webhook delivery is the problem and that the provider's delivery pipe degraded separately from merges. About 90 minutes after the relapse, Mel reports that the provider resolved both.